**I want to diff yesterday's wording of a memory against today's. I'd just call the normal "get memory" endpoint with the old ID, right?**

Past snapshots have their own endpoint. In Claude Managed Agents (beta), GetMemory reads a memory by its `mem_...` ID, while an earlier state is a memory version with a `memver_...` ID. Fetch it with GetMemoryVersion:

```http
GET /v1/memory_stores/{memory_store_id}/memory_versions/{version_id}
anthropic-version: 2026-10-21
anthropic-beta: agent-memory-2026-07-22
x-api-key: <key>
```

The response has the fields that ListMemoryVersions returns plus the complete `content`, which is the text you need for the diff. Use the list endpoint first to find yesterday's version ID. If that version was redacted, its `content` has been cleared and there is nothing to compare.